Before a three-day editing push on a client's memoir, Odette wants to make sure Claude won't stop her partway through a chapter. She has a Pro plan and has never paid for anything beyond the subscription.

She needs usage credits, which let Pro, Max, and Ultra subscribers keep working at standard API rates after their included limits run out. The setup:

1. Open Settings > Usage in her Claude account.
2. Find the Usage credits section and click the toggle.
3. Set up a payment method if none is configured yet.
4. Configure her spending preferences.
5. Click "Buy usage credits," choose an amount, and click "Continue."

Odette has to purchase credits to cover usage beyond her plan's limits, so the last step matters as much as the toggle. The expiration date for the purchase appears before she confirms.